**I'm reading through how the Apollo plugin enrolls people in a sequence. What exactly does the sequence-load skill send in that call?**

The `sequence-load` skill for Claude Code and Cowork adds contacts to an Apollo.io outreach sequence with `mcp__claude_ai_Apollo_MCP__apollo_emailer_campaigns_add_contact_ids` and sets five parameters:

- `id` is the sequence ID.
- `emailer_campaign_id` is the same sequence ID again.
- `contact_ids` is the array of IDs for the contacts it created.
- `send_email_from_email_account_id` is the ID of the chosen email account.
- `sequence_active_in_other_campaigns` is `false`, which the skill describes as the "safe default".

The sequence ID is passed twice, once in each of the first two parameters.